The SDK logs and troubleshooting reference in the partner-built Zoom plugin for Claude, kept in the anthropics/knowledge-work-plugins repository, lists what a developer should send when contacting Zoom support about an SDK problem. Its list has four items: include the SDK version, attach the log files, describe the steps to reproduce, and include the error codes. The last item carries a warning to check whether 0 means success, since the reference's error code table gives 0 as "Success (NOT error!)" on all platforms.